Getting from a list of actioned company domains to actual opportunities takes two queries in Common Room. The first returns Account records (objectType `Object`, the Account `cot_` id) whose domain field matches via `stringListFilter any`, 50 domains or fewer at a time, and that also satisfy a nested Opportunity group holding type/stage filters and a created-after-window-start clause. The second returns opportunity records created after the window began, nesting an Account group with domain `any [matched domains]`. Both go through `list_objects` under path A of the roi-attribution skill in the Common Room plugin.